Several times a day, Sofia asks Claude Code to listen to her vendor's live order feed. Each time, she has to approve the connection, and she keeps hunting for a "don't ask again for this host" choice that isn't there.

The connection is a WebSocket watch opened by the Monitor tool, which watches sources in the background. With no `Monitor` allow rule in place, Claude Code prompts before Claude opens a WebSocket, and that prompt has no option to skip later prompts for the same host.

To be rid of it, Sofia adds an allow rule for `Monitor` to her permission rules. In auto mode, the classifier makes the decision instead of her, unless an ask rule applies. An ask rule written `Bash` or `Bash(*)` still prompts her despite the `Monitor` allow rule, in v2.1.319 or later.